Model routing on the Claude API means sending different parts of an agent's work to different model tiers. It addresses the fact that real workloads are usually spiky in difficulty, so one tier for everything either over-pays on easy tasks or under-delivers on hard ones. Two routing patterns handle this. The advisor tool (enabled through a beta flag) gives a cheaper driver model a more capable model on call, and task decomposition assigns each piece of a task to the cheapest model that can handle it.